A draft from Claude that sounds generic, or that strikes the wrong tone, can be repaired by replying with more specific context. The first answer was only a place to begin, and each follow-up message in the conversation refines it. This habit of improving a response over several turns is called iteration, and the Claude Academy course Claude 101 treats it as key to better results.